**Q: Which plugins does scan-plugins look at, and how does it get their code?**

By default, the scan-plugins action from anthropics/claude-plugins-community targets the external marketplace entries that changed compared with `base-ref`. Setting `scan-all-external: true` makes it target all external entries instead, a mode meant for a nightly full sweep. For each target, it fetches the entry's pinned SHA into an isolated temp directory, using the same SSRF allowlist, quoting and `--` discipline as its companion action validate-plugins. Nothing is checked out for the Claude review: the files are read from git objects.

```yaml
        with:
          anthropic-api-key: ${{ secrets.ANTHROPIC_API_KEY }}
          scan-all-external: true
```